**When a tool block must be certain in Claude Desktop on 3P**

Writing a deny rule for the Auto mode safety classifier doesn't guarantee that a tool stays blocked. Those rules, set through `autoModeRules`, are interpreted by a model, and a `soft_deny` entry can lose to an `allow` entry. An administrator who needs a dependable block on a tool should step outside the classifier's rules and use the `disabledBuiltinTools` key.